A document controller asks whether a maintenance plan for one machine is stored in the plant's SharePoint library. A search returns nothing, and she needs to know whether that means the plan was never written.

The Claude for Manufacturing plugin in Anthropic's `claude-plugins-official` repository treats this carefully in `computed-figures.md`. A negative claim such as "has no history," "no plan exists" or "not in the file" must cite the exact query or filter that returned nothing. Where the search tool may be incomplete, and the file notes that SharePoint search under-reports, the skill is told either to enumerate the folder instead or to say "not found by search" rather than "does not exist." These are different claims, and only the first was earned. The file's sample row reads "0 — not found by search," with the note: search "PM plan"; folder not enumerated.